A true-crime podcast's fact-checking tool runs on Claude Sonnet 5.6 and lists Claude Sonnet 5.5 as its only backup. A refusal comes back anyway, with no error and no sign that the backup was tried.

The tool uses message threads (beta header `message-threads-2026-08-12`), so the Claude API reassembles the stored conversation on each turn. When it cannot rebuild that conversation for a model in `fallbacks`, server-side fallback passes over the model silently. This might happen to Claude Sonnet 5.5 on a Claude Sonnet 5.6 thread, or to Claude Opus 5.5 on a Claude Opus 5.6 thread. If the requested model refuses and no other fallback model remains, the refusal is the response you receive.

To make the skipped model reachable, send the full conversation in a request with no `thread` parameter. Do not continue the thread that returned `stop_reason: "refusal"`.